Private equity professionals who want to examine fund performance, underlying company metrics and exposure analytics over an entire private investment portfolio can do so in Claude if they are Chronograph clients with data managed on its platforms. The link is listed in the Claude Partners Directory as a Claude direct connector. It is the MCP (Model Context Protocol) server that Chronograph launched after using Claude Enterprise to scale its own operations.